Sales reps at a wholesale bakery complain that some calls show up twice in their activity history. The operations analyst who maintains the integration suspects that her code has processed the same notification more than once.

For Zoom Smart Embed, the field that addresses this is `event.id`. The Smart Embed Event Contract, a reference file in the phone skill of the Zoom plugin for Claude, says that `event.id` can be used for deduplication and idempotency. Deduplication means dropping repeats, and idempotency means that handling the same event again has no further effect.

She can record each `event.id` after processing its event, check incoming events against that record, and skip any whose `event.id` is already there. With that check in front of the step that writes history, a repeated event adds no second row.